**Remove a group's plugin install setting: DELETE on the same path I used to set it?**

Correct. In Anthropic's organization Plugins API, Remove Plugin Installation Setting uses the same path as Set Plugin Installation Setting, with the `DELETE` method instead of `POST`:

```
DELETE /v1/organizations/plugins/{plugin_id}/installation_settings/{target}
```

This removes an organization-owned Plugin's own installation setting, either for one RBAC Group, as in your case, or for the whole organization. An installation setting is what says which members the Plugin is for. Note that the call removes the setting and is separate from deleting the Plugin itself, which is done with `DELETE /v1/organizations/plugins/{plugin_id}`.